**How is the claude.com changelog post about Claude and Apple's Foundation Models framework categorized? I'm trying to work out who it's aimed at.**

The entry, titled "Call Claude from Apple's Foundation Models framework" and dated June 9, 2026, carries three labels. It is marked Beta, its department is listed as Engineering, and its account type is listed as API. Those labels match the content: the entry announces a Swift package, in beta, that lets developers call Claude through `LanguageModelSession`, the same API used for Apple's on-device model.